The catalog refresh in the seo-ai-visibility skill of Anthropic's small-business plugin has a connected path for Shopify and Wix stores and a CSV path for stores on neither. The CSV path, in which Claude rewrites a product export and returns it, keeps the method unchanged: "Same scoring, same revenue ordering, same batching in the review." One thing differs, which is that the store owner clicks import.